Dashboards built during the Claude API's OpenTelemetry beta may chart compaction token usage, or group compactions by model, by reading `anthropic.compaction` spans. Migrating such a query means going one step down the trace. Locate the compaction span, then read both values from the spans nested under it, which are named `anthropic.model_request`.